Priya builds a meeting bot for a tutoring company, and it has already joined a Zoom call on Windows and started raw recording. Before it can grab anyone's camera feed, it has to know who is in the room.

The raw video capture guide for the Zoom Windows Meeting SDK, part of the partner-built Zoom plugin in Anthropic's knowledge-work-plugins repository, handles this in Step 3. The bot asks the meeting service for an `IMeetingParticipantsController*`, then calls `GetParticipantsList()`, which returns user IDs as an `IList<unsigned int>*`. `GetCount()` gives the size and `GetItem(index)` reads one entry. The example stops when the controller is null or the list is null or empty.

```cpp
IMeetingParticipantsController* participantsCtrl =
    meetingService->GetMeetingParticipantsController();
if (!participantsCtrl) return;

IList<unsigned int>* participantList = participantsCtrl->GetParticipantsList();
if (!participantList || participantList->GetCount() == 0) return;

uint32_t userId = participantList->GetItem(0);
```